The practice profile used by the IP Counsel Plugin in Anthropic's claude-for-legal repository can be changed in three ways. A user can re-run setup, edit the file at `~/.claude/plugins/config/claude-for-legal/ip-legal/CLAUDE.md` directly, or tell one of the plugin's skills to record a new position. The profile is the plain-English account of the practice that the cold-start interview writes on first use, and that interview is run with this command:

```
/ip-legal:cold-start-interview
```